Before writing any integration code, a systems administrator at a publishing house wants to prove from a terminal that her key can fetch a plugin's files. A single curl command against the Download Plugin Version Archive endpoint of Anthropic's Plugins API (Claude Enterprise only) does it:

```bash
curl https://api.anthropic.com/v1/organizations/plugins/$PLUGIN_ID/versions/$VERSION/content \
    -H 'anthropic-version: 2026-10-21' \
    -H "Authorization: Bearer $ANTHROPIC_API_KEY"
```

She sets `PLUGIN_ID` to the `plugin_`-prefixed ID and `VERSION` to a `pluginver_`-prefixed ID, since `latest` is not accepted. `ANTHROPIC_API_KEY` holds an Admin API key with `read:plugins` or `read:org_audit`, or a Compliance Access Key with `read:compliance_org_data` while the Compliance API is enabled. The response body is the `.zip` archive.